**Per-tool member types for toolset settings**

A per-tool member type is one branch of the union that the Claude SDKs use for `configs` entries, the per-tool settings of the Claude Managed Agents (beta) toolset. Every built-in tool has one member, and `type` is the discriminator. Where an SDK takes typed values instead of plain dictionaries or hashes, the union is the element type of `configs` (`Configs` in C# and Go), and you construct each entry from the member for its tool. The serialized JSON of the entry is unaffected by this typing.